A docketing clerk finds a finished-looking brief section in the matter folder on the afternoon it is due. Can it go to the court as it stands?

The preface answers that. The brief-section-drafter skill, part of the litigation-legal plugin in Anthropic's claude-for-legal repository, has Claude place drafting notes for the reviewing attorney ahead of its output, and the template labels the work "Draft only — not a filing." It explains that filing initiates or participates in a proceeding and carries Rule 11 / Rule 3.3 exposure. A licensed attorney reviews, edits and takes professional responsibility before it goes on the docket. The notice closes with "Do not file unreviewed."

The clerk's next step is to get the draft to a licensed attorney. The skill produces a draft, not a final brief, and never files anything itself.